**Q: I'm mocking the Claude API in our tests. What does success look like when a member is removed from an RBAC group?**

A successful request to the Remove RBAC Group Member endpoint, `DELETE /v1/organizations/rbac_groups/{rbac_group_id}/members/{user_id}`, comes back with HTTP 200 and a JSON body like this:

```json
{
  "rbac_group_id": "rbac_group_012rppKaSVsmTo6NqRDXQXNF",
  "type": "rbac_group_member_deleted",
  "user_id": "user_01WxYzAbCdEfGhJkMnPqRsTu"
}
```

That body is a `DeletedRBACGroupMember` object. The two IDs are sample strings, while `type` is always `"rbac_group_member_deleted"`. The real endpoint is limited to Claude Enterprise organizations and cannot modify the membership of groups provisioned by an identity provider (source type `"scim"`).